**Q: My team already uses Better Stack. If we hook it up to Claude, I assume Claude only gets to read our logs, right? Or can it actually do things?**

It can do more than read. According to its listing in the Claude plugin marketplace, the Better Stack plugin for Claude connects Claude to your Better Stack Uptime and Telemetry data, and the agent can then do four kinds of work: query logs and metrics, build dashboards, manage uptime monitors, and respond to incidents. Querying is the read side, while the other three involve creating or changing things in Better Stack. All of this is done in natural language, so you describe the task to Claude in ordinary words.